# Ticket to the PKI team: certificates for our Claude Enterprise MCP tunnel

**Background.** We are deploying an MCP tunnel stack with Docker Compose so that Claude can use our internal MCP servers. The stack's proxy needs a server certificate from a certificate authority (CA) that the tunnel trusts. We chose the "Your own server certificate" option, which keeps the CA key out of the deployment.

**Request 1: a root CA.** Please create a self-signed root in your certificate system that meets all the tunnel's CA certificate requirements, and send its certificate as `ca.crt`. Dedicate it to this tunnel. Anyone who holds a connect token and can get a certificate for our tunnel domain from that CA can impersonate our proxy. If a CA made for this option is already active on the tunnel, tell us instead: we will use its `ca.crt` and skip creating and adding one, since a new CA takes one of the tunnel's two places.

**Request 2: a server certificate.** Issue `tls.crt` and `tls.key` directly from that root, meeting all the server certificate requirements. Using the domain on the tunnel's page, name either `*.<your-tunnel-domain>` or each route's hostname, such as `docs.abc123.tunnel.anthropic.com` for a route called `docs`.

**Our steps afterward, in order.**

1. Add the CA to the tunnel with an Owner.
2. Check the server certificate, and stop if it fails.
3. Delete the `setup` service from `docker-compose.yaml`.
4. Install the files:

```bash
sudo install -m 0600 -o 65532 -g 65532 /path/to/tls.crt /path/to/tls.key data/
```

**Ongoing work.** This option runs no setup component and no renewal job, so the server certificate has to be renewed by us, with your help, before it expires.